**Q: My Claude Fable 5 harness spawns fresh helper agents for each subtask and waits for every one to return. One straggler holds everything up. Is there a better design?**

Two changes help. First, have the orchestrator (the main agent coordinating the work) communicate asynchronously with its subagents (the helpers). With Claude Fable 5, that is preferred over blocking until each subagent comes back, and it lets the orchestrator continue working while they run.

Second, keep subagents alive across subtasks so that they retain their context. Long-lived subagents save both time and cost through cache reads, and they avoid the bottleneck you describe, where progress is limited by the slowest subagent. In the orchestrator's prompt, you can also tell Claude Fable 5 to intervene when a subagent goes off track or is missing relevant context.